**Q: Does `RefreshToken` go at the same level as `AccessToken` when I create an MCP OAuth credential for Managed Agents? That's how my token response is shaped.**

No, the Go SDK's beta types for Claude Managed Agents use two levels. `anthropic.BetaManagedAgentsMCPOAuthCreateParams`, which describes a new vault credential, has `MCPServerURL` and `AccessToken` (plain strings), `ExpiresAt` (built with `anthropic.Time`), and `Refresh`. The refresh token belongs in that nested struct:

```go
oauth := anthropic.BetaManagedAgentsMCPOAuthCreateParams{
    MCPServerURL: "https://mcp.slack.com/mcp",
    AccessToken:  "xoxp-...",
    ExpiresAt:    anthropic.Time(time.Date(2026, time.April, 15, 0, 0, 0, 0, time.UTC)),
    Refresh: anthropic.BetaManagedAgentsMCPOAuthRefreshParams{
        TokenEndpoint:     "https://slack.com/api/oauth.v2.access",
        ClientID:          "1234567890.0987654321",
        Scope:             anthropic.String("channels:read chat:write"),
        RefreshToken:      "xoxe-1-...",
        TokenEndpointAuth: endpointAuth,
    },
}
```

`endpointAuth` is your `anthropic.BetaManagedAgentsMCPOAuthRefreshParamsTokenEndpointAuthUnion` value, which holds the client secret under `OfClientSecretPost`.